**Reserved MCP server names**

`__proto__`, `__defineGetter__`, `__defineSetter__`, `__lookupGetter__` and `__lookupSetter__` are reserved names for MCP (Model Context Protocol) servers in the TypeScript Claude Agent SDK. Version 0.3.299 began enforcing the reservation in three places: `initialize`, `mcp_set_servers` and `claim_session` were each changed to refuse a server that carries one of these five names. A server with such a name needs a different one to be accepted.